**Preview goes quiet whenever the agent uses a tool**

*So my Claude Managed Agents UI types out the agent's sentences nicely, but nothing incremental ever shows up for tool calls or what the tools return. Did I miss an option?*

No option covers that. Event deltas, the beta feature behind your typing effect, preview assistant text only. Tool use, tool results, and MCP results are never previewed, so no `event_delta` will carry a partial tool call or a partial result.

The `event_deltas[]` parameter accepts just `agent.message` and `agent.thinking`, and any other value returns a 400. Previews are also limited to the thread your connection is reading. Limit the incremental rendering in your UI to the agent's text.